PR Steward works on a team's open GitHub pull requests, each in a cloud session. In an Anthropic-hosted environment, that session is started in auto mode, the mode in which a check, made by a model's judgment, evaluates commands that no permission rule matches. If the session makes a request for permission, the request is denied.